**Group availability and synced group visibility in Claude**

Group availability marks the limit of a visibility rule in Claude centralized management: until it is available, every Enterprise child organization admin can see every synced group from every identity provider under the parent organization. Groups from a test identity provider are included. An identity provider here is one SSO application with its SCIM provisioning, and connecting several is a beta feature for parent organizations enrolled in centralized management on Enterprise plans and Claude Platform.